**The screen and the transcript: two stores to update after a refusal**

A chat client keeps two records of a turn: what the user sees and what goes into `messages`. When a Claude API request with Resumable Messages (beta) is refused partway, a block may be left incomplete, and the two records need different edits. There are three paths.

*Client retry, takeover.* The client retries on another model with the resumption token and the turn's complete blocks. The response starts with a `fallback` block. In the transcript, its `content` is added to the existing `assistant` message, after the earlier blocks of the turn. On screen, the incomplete block is removed, since the other model never sees it.

*Client retry, fresh start.* The client retries with the token but without the turn's blocks. The transcript drops those blocks, the request sends `container` as the turn's first request did, and server tools can run again. The incomplete block comes off the screen in this path too.

*Server-side fallback.* Here the request itself uses server-side fallback, which can trigger even when the refusal falls inside a tool call. The response's `content` keeps the complete blocks from the model that refused and omits the incomplete one, so the display has to lose it as well.

Streaming adds an indexing detail to the third path. A block that closes with `incomplete: true` is left out, and the `fallback` block then arrives under that same `index`. If the block at index 2 closes as incomplete, the `fallback` block becomes index 2. A client that stores blocks by index should therefore empty that slot before filling it again.